**The resolved-address check in srt: host addresses and configured entries**

The resolved-address check of Anthropic Sandbox Runtime (srt) filters the addresses an allowed hostname resolves to. Beyond fixed ranges such as loopback, it denies every address currently assigned to one of the host's own network interfaces, since a service bound to `0.0.0.0` answers on the LAN or global address exactly as it does on loopback. Two configured lists feed the denied set too: each IP literal in `deniedDomains`, with its `:port` honoured when it has one, and everything in `deniedResolvedAddresses`.